**How do I turn on a pre-release Claude API feature from the TypeScript SDK?**

In the Anthropic TypeScript SDK (`@anthropic-ai/sdk`), these are called beta features. Anthropic makes them available before general release to collect early feedback and test new functionality. Using one takes two steps. First, call the API through the client's `beta` property, which gives access to most beta features: for messages, that means `client.beta.messages.create()`. Second, enable the specific feature by adding its beta header value, a string that identifies the feature, to the `betas` array when you create the message. Context editing, for example, is switched on with `betas: ["context-management-2025-06-27"]`.